**Q: Am I right that Claude Code now explains itself when IT drops in a managed MCP file mid-session and my servers stop loading?**

That's correct for Claude Code 2.1.326 onward. The release added a message that explains why MCP servers stop loading when an administrator adds `managed-mcp.json` while a session is running. A similar note arrived for plugins in the same version: if a field in a plugin's `plugin.json`, such as `author` or `homepage`, is malformed and gets ignored, both `/plugin` and `claude plugin list` now say so.